**What happens to old Claude conversations after opting out of training**

Data that went into a finished model, or into a training run already in progress, remains there when a consumer Claude user (on Free, Pro or Max, for instance) opts out of model training. What the opt-out does change for older material is its later use: chats and coding sessions stored earlier are left out of future training runs. The opt-out is made by turning off the "Help Improve Claude" toggle. Safety-flagged conversations are an exception and may still support Anthropic's trust and safety work.